Beta is the status of context editing across the board on Claude Platform. The feature, which clears chosen content such as tool results and thinking blocks from conversation history, is in beta on every model and on each platform that supports it, from the Claude API to Amazon Bedrock and Microsoft Foundry. The API that provides it is the Messages API, and requests need the `context-management-2025-06-27` beta header to use it.